**One duration, two possible causes**

An agentic eval reports that an episode, one complete run of a task, took a long time. From that single number nobody can say whether the Claude model was slow to respond or whether one of the agent's tools was slow to return. Separating the two causes requires finer data: tokens, cost and timing captured for every model call and every tool call individually. This finer record is the per-call breakdown.